**The two callers in an OAuth sign-in through an MCP tunnel**

An OAuth sign-in through an MCP tunnel in Claude Enterprise involves two callers with different network requirements. The member's browser calls the authorization endpoint, which must be public or on a corporate network that the device is on. Claude calls the metadata, the token endpoint, and any dynamic client registration endpoint, and each of these must be public or on a tunnel hostname. The split matters because a tunnel hostname, such as `https://auth.abc123.tunnel.anthropic.com`, accepts connections only from Claude, so a browser can't load it.